**One repository, two definitions of the same helper**

Fatima works in a large repository where the root has a general `test-writer` helper for Claude Code and the `mobile` folder has its own, tuned for the app. She has been renaming files back and forth to control which one gets used.

The shuffling isn't needed. Those helpers are project subagents, defined in `.claude/agents/` directories. Claude Code discovers them by walking up from the current working directory, scanning each `.claude/agents/` it meets on the way to the repository root. If more than one of these nested directories defines the same `name`, the definition nearest the working directory is the one used.

With `mobile` as her working directory, Fatima gets the `test-writer` from `mobile/.claude/agents/`, and the root's other subagents are still found on the walk up.